A members-only book club reviews each sign-up for its author evening. The treasurer accepts paid members, turns away others and sometimes withdraws a place, and she wants buttons in the club's admin page for all three.

One Zoom REST API call covers them. A registrant, meaning a person signed up for the meeting, has their status changed with `PUT https://api.zoom.us/v2/meetings/{meetingId}/registrants/status`. The body carries an `action` of `approve`, `deny` or `cancel` and a `registrants` array of objects such as `{ id: registrantId }`. The Meeting Automation guide in the Zoom plugin, a partner-built Claude plugin in Anthropic's knowledge-work-plugins repository, writes it this way:

```javascript
async function updateRegistrantStatus(meetingId, registrantId, action) {
  // action: 'approve', 'deny', 'cancel'
  await axios.put(
    `https://api.zoom.us/v2/meetings/${meetingId}/registrants/status`,
    {
      action: action,
      registrants: [{ id: registrantId }]
    },
    { headers: { 'Authorization': `Bearer ${accessToken}` }}
  );
}
```

Each button calls the same function with a different `action`.